Samir is a computer science student with a free weekend and a list of tutorial notebooks in front of him. He cannot tell whether they must be read in sequence or which one to open first.

The guided tutorials in the Claude Managed Agents cookbooks are end-to-end tutorials that teach the Managed Agents API surface through realistic workflows. They have no strict reading order, so Samir may jump to any topic. A good entry point is `CMA_iterate_fix_failing_tests.ipynb`, because it introduces every API shape the others build on. It runs a do, observe and fix loop on a failing test suite and, while getting a buggy package to green, introduces the agent, environment and session, file mounts, and the streaming event loop. After that notebook, Samir can take the remaining tutorials in whatever order suits him.